**Our Enterprise Frontier Safeguards bucket has been live for a while. How do I update the stack, and can I change the bucket name while I'm there?**

Keep the name. Once the Enterprise Frontier Safeguards (EFS) storage setup is established, changing `BucketName`, `OrganizationId` or `UserProfileId` cuts Anthropic off from that bucket.

For an update, rerun the `aws cloudformation deploy` command you used originally, including its `--parameter-overrides` part. Watch how omitted parameters behave: any parameter you leave out of the command holds on to its previous value, even when the template file contains a different one. So if you want a new value to apply, such as `ReviewExpiryDays=<days>` for the review file expiry period, state it in `--parameter-overrides`.